**`time_bucket_width` and boundary rounding**

`time_bucket_width` determines how Claude Platform's beta Usage and Cost Analytics API adjusts a requested range. Both `starting_at` and `ending_at` are rounded down to a UTC bucket boundary, and when no width is set they are rounded down to the hour. With `time_bucket_width=1h`:

- `starting_at` of `2026-09-01T10:43:00Z` is treated as `2026-09-01T10:00:00Z`.
- `ending_at` of `2026-09-01T15:43:00Z` is treated as `2026-09-01T15:00:00Z`.

The response covers 10:00 to 15:00 UTC.